**When the plugin itself is the reason**

Rosa is testing two plugins on a remote data server. A colleague's plugin runs its automatic checks there, but hers doesn't, although both work on her laptop. She added hers from a folder on her own disk.

That origin explains it. In a Claude Desktop SSH remote session, where the Claude Code engine runs on the host, a plugin runs without its hooks if it comes from a marketplace that the user added from a folder or file on the device.

Other traits of a plugin have the same result. One is declaring `userConfig` options or dependencies. Another is having a mod: Claude Desktop then leaves out the whole `hooks` directory, so the mod doesn't run on the host either. If the plugin's manifest declares hooks and its hooks stay on the device, the plugin isn't copied at all.